An operations analyst asks her Claude Agent SDK agent to pull a large log export through an MCP (Model Context Protocol) tool. The tool succeeds, but the result that comes back is an error message containing a file path. She assumes the data was lost and starts writing her own pagination wrapper.

The data is still there. The Agent SDK applies the same MCP output limits as Claude Code. When a successful tool result has no image content and is larger than 25,000 tokens, Claude Code saves the output to a file and replaces the tool result with an error message naming that file's path. The agent can then read the output back in portions.

The `MAX_MCP_OUTPUT_TOKENS` environment variable changes the token limit. Separately, successful text results over 50,000 characters go to a file unless the tool declares `anthropic/maxResultSizeChars`.